**Q: Besides giants like Accenture and PwC, which firms set targets for Claude certifications, and how large were they?**

A: Anthropic's July 23, 2026 announcement named six more firms, noting that specialist AI-native and boutique consultancies were certifying entire delivery teams. Ascendion planned to certify its entire 8,000-person engineering team before 2027. EPAM was to have more than 10,000 Claude-certified architects, including 250 specialized forward-deployed engineers. Wipro was to certify 10,000 front-line delivery experts within 18 months. Fractal targeted 2,000 certified practitioners, Globant was growing a practice toward 5,000 certified architects, and Persistent expected more than 3,000 Claude certifications by the end of 2026. All of these figures were targets or expectations at the time.